**Measuring a prompt across varied inputs**

Gut feeling and a handful of manual trials are a thin basis for saying how a Claude prompt copes with many different inputs. A measurable score answers that question with objective data. To get such scores, a developer runs the prompt through a prompt evaluation pipeline, the automated testing process that rates performance over a variety of inputs.